**Q: The line right after my batch submission tries to save Claude's PDF summaries to a database, and there's nothing to save. Did the batch fail?**

An absence of answers at that moment is expected. In the Python SDK, `client.messages.batches.create` gives back a message batch object, and the Message Batches API carries out the PDF requests asynchronously. The call returning tells you that the batch was created, not that Claude has finished reading the documents.

Restructure the program into stages. First submit the `requests` list and keep the returned batch object. Next, check the batch's progress. Fetch the results only after processing ends, and write them to your database then.

When your code needs a reply from the same call, use `client.messages.create` with the PDF's `document` block instead, since its response carries the answer in `message.content`.